An advisor has inherited thirty households from a retiring colleague. For some she finds a written investment policy of uncertain age, and for others nothing at all. She needs each review to say plainly what its numbers are measured against.

The portfolio-rebalance-review skill in Anthropic's Claude for Financial Advisors plugin has a "Reference on file" item in the Flags section of its drift-analysis template:

```
- **Reference on file:** [IPS last reviewed [date] against the firm's cadence | no IPS or stated risk tolerance on file — figures above are against [the reference] only]
```

An IPS is an investment policy statement. When one exists, the flag gives the date it was last reviewed, set against the firm's review cadence. Otherwise the flag states that no IPS or stated risk tolerance is on file and that the figures are against the named reference only.